# Comparison: Claude Sonnet 4.5 against other Claude models on Diode Computers' reference designs

On December 12, 2025, Anthropic reported how electrical engineers at Diode Computers judged reference designs generated by different Claude models. A reference design lays out the supporting components that a chip needs to operate, and these designs were written in Zener, Diode's language for PCB schematics.

The benchmark was a blind head-to-head evaluation on a test set of generated designs. Anthropic named the models as Claude Opus 4.1, Claude Sonnet 4 and Claude Sonnet 4.5, and said that the engineers preferred Claude Sonnet 4.5's designs 8 out of 10 times.

A caption in Anthropic's article gives the preference by matchup:

| Matchup | Preferred Sonnet 4.5 | Preferred the other model |
|---|---|---|
| Sonnet 4.5 vs Opus 4 | 60% | 40% |
| Sonnet 4.5 vs Sonnet 4 | 82% | 18% |

The caption calls the Opus model Opus 4, while the body text lists Claude Opus 4.1.

Anthropic also described how the designs differed. Compared to the other models, Claude Sonnet 4.5 was more likely to pick up on small nuances in the documentation, and it was better at following the conventions and semantics of Diode's toolchain.

Those strengths can be read beside the three common failure modes that Anthropic listed for auto-generating reference designs, which it did not tie to a particular model version:

1. Missing nuances from the datasheet about how circuits should be configured.
2. Misinterpreting reference schematic images.
3. Misunderstanding or misusing Zener.